Handed a launch date, an IT project lead at an engineering consultancy is tempted to log in and start flipping settings right away. Her colleague argues for the opposite: do nothing until the security team finishes its review.

Neither sequence suits an enterprise rollout of Claude Cowork, the product that lets staff delegate multi-step knowledge work to Claude. The planning and prerequisite steps should be completed before touching any admin console. They include assembling the rollout team, planning installation of the Claude Desktop app, choosing the org architecture, confirming endpoint and network prerequisites, and planning billing and seats. The security review does not have to block them, because it can run in parallel with the other steps. She starts the review now, works through planning alongside it, and opens the admin console once planning is done.